Prebuilt self-hosted workers serve self-hosted environments in Claude Managed Agents. Each worker claims sessions from the environment and then runs the tool calls of those sessions. You can find them in the `ant` CLI and in three SDKs: Python, TypeScript and Go. The worker has a second duty when an agent uses a memory store, which is a collection of text documents that persists across sessions. Your worker downloads the memory store into the self-hosted sandbox and syncs it back to the store.